Permission checks alone can miss an agent that drifts from its purpose or is being misused. Comparing every request with what the agent is meant to do and how it normally behaves catches those cases. For Claude Code and Claude Enterprise agents, Reva.ai offers this runtime authorization: policy gets evaluated at the moment of action through pre-tool hooks and Inference Hooks. Reva.ai appears among the integration partners for the Claude Compliance API.